**How do I stop an agent session that's mid-run on Anthropic-managed Claude on Google Cloud?**

For a Claude Managed Agents session on Claude Models on Google Cloud (Anthropic managed), take three steps in order:

1. Send a `user.interrupt` event to the session. Don't follow it with a `user.message` event.
2. Wait for the session's status to reach `idle`.
3. Archive or delete the session if you have no further use for it.

Only the last step is conditional: skip it if you still need the session. Revoking Google Cloud access from the identity that created the session is no substitute for these steps, because access is checked at creation and not while the session runs.